A product manager planning a launch hears her product called "defensive" in one meeting and "offensive" in another. She needs to know which label is right, because the obligations differ.

In the Anthropic Cyber Defender Program Requirements (version 1.0, effective November 16, 2026), the label depends on the access tier. A Defensive Constrained Offering makes a Program Model available at the Defense Access tier. An Offensive Constrained Offering makes a Program Model available above that tier, meaning Red Team Access or Specialized Access. The Offering Approval states the tier for each Program Offering, so that document settles the question.

If her product falls on the offensive side, she should plan for more work. Additional requirements apply to Offensive Constrained Offerings depending on the product. Anthropic provides them in writing before issuing an Offering Approval, and her company must meet and maintain them.